Suspecting a misrouted request, the developer of an energy utility's outage FAQ bot spends a morning checking endpoints. The bot is configured for Claude on Microsoft Foundry, yet the 400 `invalid_request_error` names something else:

```text
The `fallbacks` parameter is not supported for Azure AI Foundry requests.
```

The two names refer to one platform. "Azure AI Foundry" is simply the name that this message uses for Microsoft Foundry, so the wording doesn't point to a different service. The actual cause is the `fallbacks` field, which configures server-side fallback, the beta feature in which the API retries a refused request on another model. Microsoft Foundry doesn't have that feature. The bot should stop sending the field and handle refusals with client-side fallback or its own retry.